**March 2, 2026: authorization for joining outside Zoom meetings**

From March 2, 2026, an app that joins a Zoom meeting outside its own account must be authorized, according to the Zoom plugin's guide to the Meeting SDK for Linux. The app supplies one of three tokens in `JoinParam`. Specific use cases can pass an On Behalf Token as `onBehalfToken`, and a Zoom Access Key (ZAK Token) can be passed as `userZAK`. For bots, the guide recommends `app_privilege_token`, which holds the App Privilege Token (OBF).